**We want Claude to read a wiki that sits at a private address on our network. I paste the link right into the user message and it still gets refused. Why?**

Private addresses fall under Anthropic-side restrictions on the Claude API's web fetch tool, and a blocked URL returns the error code `url_not_allowed`. Pasting the link into a user message satisfies the rule that a URL must already appear in the conversation, but that rule is separate and has its own code, `url_not_in_prior_context`.

The code `url_not_allowed` has two groups of causes:

* **Domain filtering rules**, such as `allowed_domains` and `blocked_domains`, including your organization's settings.
* **Anthropic-side restrictions**, such as private addresses, `robots.txt`, and URLs that appear to contain a credential you did not provide.

A public page can therefore be refused as well, for example because of `robots.txt`.